**Why CLAUDE.md loads automatically, and when it stops**

A plain `query()` call in the Claude Agent SDK picks up both the project's CLAUDE.md and the user's `~/.claude/CLAUDE.md` with no extra configuration, because the `'project'` and `'user'` setting sources are on by default. An explicit list changes that, and a CLAUDE.md whose source is missing from the list is not read. The list is `setting_sources` in Python and `settingSources` in TypeScript. A Python agent that needs both files names both:

```python
setting_sources=["user", "project"]
```